The merger-model skill in Anthropic's anthropics/financial-services repository tells Claude to begin by gathering data on both companies. For the acquirer, the list is company name, current share price, shares outstanding, LTM and NTM EPS (last and next twelve months' earnings per share, GAAP and adjusted), P/E multiple, pre-tax cost of debt, tax rate, cash on balance sheet and existing debt. The target list is shorter: company name, current share price and shares outstanding (if public), LTM and NTM EPS or net income, and enterprise value or equity value.